Single sign-on works, launch emails have gone out, and training sessions have run at the architecture firm where Devon manages operations. He assumes the Claude Enterprise project is finished and wonders whether to disband the rollout team. One phase remains. A Claude Enterprise deployment has four phases: Technical Setup, Change Management & Launch, Enablement & Training, and Scaling Adoption.

Phase 4, Scaling Adoption, comes after initial deployment and has three aims: expanding usage, building internal ownership, and demonstrating sustained value across the organization. For Devon, expanding usage means bringing in more teams, starting with those that have strong use case fit and willing champions (enthusiastic early adopters). Building ownership means designating a program owner. Demonstrating value means shifting from activity metrics to business outcomes and reporting them on a regular cadence, such as quarterly business reviews.